Imagine an agent building a spreadsheet that gets scored, corrected and scored again. On Claude Managed Agents (beta), the harness runs that iterate, grade, revise cycle for you. When does it end? It ends if the spreadsheet satisfies the rubric, the list of criteria you supplied. It also ends if the count of iterations reaches the `max_iterations` limit, or if the work is interrupted. The feature behind this behavior is called an outcome, and you set one with a `user.define_outcome` event.